**Q: Before I try it, could you walk me through what actually happens when I run `/ip-legal:customize` in Anthropic's IP Counsel plugin?**

The customize skill in the ip-legal plugin of the claude-for-legal repository lays out a fixed sequence for Claude. Claude first reads your config, then shows a grouped map of your IP practice profile with a one-line summary of each current value. It asks what you would like to adjust, and you can pick a section or describe the change in your own words. For the item you choose, Claude shows the current value, asks for the new one, explains what changes downstream, confirms with you, and writes the change to the config. It closes by telling you that your next output will reflect the change.